A travel app that must chat in Italian, Hindi and Simplified Chinese does not narrow the list of Claude models its developer can pick from. Small, large, recent or older, each model handles such conversations, because the capability involved, called multilingual support, ships with all of them. That includes `claude-haiku-4-5-20251001` as well as `claude-mythos-5-2`. The model decision can then rest on other grounds, for example how output quality in the needed languages compares with cost and latency.